The Context7 plugin, listed in the Claude marketplace, works by connecting to Context7's hosted remote MCP server at https://mcp.context7.com/mcp. Because the server is hosted remotely, the user does not need Node.js or npx on the local machine. The user authenticates with Context7 when a prompt to do so appears.